**A missing `extensions` field in an MCP `initialize` exchange**

An omitted `extensions` field signals lack of support on Model Context Protocol (MCP) version `2025-11-25` and earlier. If the other side's capabilities contain no `extensions` field at all, or contain one that leaves out a given extension, that extension should be treated as unsupported. Graceful degradation then applies, meaning a fallback to core protocol behavior or, for a mandatory extension, rejection with an appropriate error.